`CallWithBearerToken` and `AssumeConsole` have a property in common on Claude Platform on AWS: neither IAM action binds to a workspace ARN. The first is required to authenticate with an API key, and the second to open the Claude Console. A statement such as the following grants neither one, despite its wildcard:

```json
{
  "Effect": "Allow",
  "Action": "aws-external-anthropic:*",
  "Resource": "arn:aws:aws-external-anthropic:us-west-2:123456789012:workspace/wrkspc_01AbCdEf23GhIj"
}
```